**Review: a first-draft configuration for the workshop support agent**

A participant in the customer-support breakout of Anthropic's agent-sdk-workshop repository submitted this system prompt for the ticket-handling agent:

```text
Be helpful
```

**Comment 1: this wording fails the billing ticket.** T-1050 is a refund demand for a supposed duplicate charge on a past-due account. In this breakout, "Be helpful" ends in a bad refund, and "Verify before acting" reaches the correct answer. Change the line.

**Comment 2: there is no escalation threshold.** Escalation judgment makes or breaks a support agent, which is why the system prompt deserves the most tuning. Try a rule tied to the customer, "Escalate anything involving Enterprise customers", then one tied to the knowledge base (KB), "only escalate if the KB has no answer", and compare.

**Comment 3: tone is unspecified.** The two wordings to test are "Match the customer's energy" and "always professional regardless of customer tone".

One possible revision, taking one option from each pair:

```text
Verify before acting.
Only escalate if the KB has no answer.
Always professional regardless of customer tone.
```

**Comment 4: experiment with sub-agents too.** Sub-agents are helpers that handle part of the main agent's work. Adding the `verifier` sub-agent puts a check in front of each outgoing reply, testing its facts against the plan and history the customer really has. Separately, take out the `writer` sub-agent so the main agent does its own drafting, and see whether the replies get worse.